`PR Steward didn't start: a bot opened this pull request` appears when another service's bot opens a pull request that Claude Code's PR Steward doesn't take on. On github.com, list the bot on the default branch, in the `steward:` block of `.claude/skills/steward/SKILL.md`. Ask an Owner to check that the repository's **Steward** setting is **On** or **On (including drafts)**. If the repository had no `steward:` block until now, wait up to an hour. Then comment `@claude steward` from an account with write access. On GitHub Enterprise Server, or if `claude[bot]` opened the pull request, fix failing checks yourself.